Someone creating a Compliance Access Key to read organization settings will find no settings-specific scope to select. The Claude Compliance API has retired `read:compliance_org_settings`, which now authorizes nothing and cannot be granted. Calls to `GET /v1/compliance/organizations/{organization_id}/settings` are instead covered by the scope that the rest of the organization endpoints use, `read:compliance_org_data`. The 403 message for this endpoint lists the audit scope `read:org_audit` as an accepted alternative.